**Q: A teammate on an older `ant` build can't apply an untouched deployment. Should they just use `--force`?**

Have them update first. Some versions of the Anthropic CLI (`ant`) older than 2.18.0 read the `async_tools` field in a Claude Managed Agents deployment's response as an edit, so `ant apply` refuses a deployment that nobody changed. Version 2.18.0 or later fixes this.

```sh
ant --version
curl -fsSL https://platform.claude.com/install/ant.sh | sh   # Linux, WSL, macOS: rerun to upgrade
```

A refusal on 2.18.0 or later can have a different cause: the deployment was paused or unpaused since its last apply. That case does need `--force`, which should be added only after checking, each time, that nobody made other changes to the resources.